**31 rules to check before a ClickHouse recommendation**

Thirty-one rules must be checked before any recommendation is given, according to the description of a skill for reviewing ClickHouse schemas, queries and configurations. The same description marks the skill as mandatory for such reviews and directs Claude to read the rule files that apply and to cite specific rules. This skill is `clickhouse-best-practices`, part of the ClickHouse Best Practices plugin, whose own summary in Claude's marketplace counts 28 rules rather than 31.